While testing a bike-sharing app's FAQ search, a developer embeds "How do I unlock a bike?" twice with Voyage AI's `voyage-4`, once labelled as a stored entry and once as a rider's question. The developer wants to know what the label does to the text before trusting these vectors to choose passages for Claude.

Voyage AI is a third-party provider of embeddings, the numeric text representations that Anthropic does not itself offer. Setting its `input_type` parameter prepends a special prompt to the input before embedding:

- `input_type="query"` adds `"Represent the query for retrieving supporting documents: "`.
- `input_type="document"` adds `"Represent the document for retrieval: "`.

So the rider's question is embedded as "Represent the query for retrieving supporting documents: How do I unlock a bike?", while the stored entry becomes "Represent the document for retrieval: How do I unlock a bike?". The developer sends plain text and sets the parameter for each role.